Getting a customer started on their own application to Anthropic for Enterprise Frontier Safeguards (EFS) falls to the platform that serves them on Claude Platform. With the user profile in place, the platform passes along the instructions titled "Apply from a vendor's link". What follows depends on the customer. One who says the user profile for their internal use is already linked needs no link created. For anyone else, the platform waits until they're ready and then creates an enrollment link for the profile.